A platform administrator maintains several multi-agent jobs that his team runs through Claude Code. He wants all the helper agents in a run to use one particular model, and he has been rewording prompts one at a time to get there.

For dynamic workflows (Claude Code runs, from CLI v2.1.154, in which Claude writes a script that spawns subagents), one setting does this. The `CLAUDE_CODE_SUBAGENT_MODEL` environment variable overrides the model of every agent in the workflow at once:

```
CLAUDE_CODE_SUBAGENT_MODEL=claude-sonnet-5-5
```

Without the variable, each agent runs on the session's model by default, and the script can route individual stages to other models as steered by the prompt. The variable suits his case because he wants a single choice across the run. A colleague who wants a cheaper model for one stage only should ask for that in the prompt instead.